**Chart 2.0.0 and the relocated tunnel ID**

Version 2.0.0 of Anthropic's MCP tunnel Helm chart relocates the tunnel ID from `api.wif.tunnelId` to `tunnel.id`. Ahead of an upgrade from 1.x, edit `values.yaml` so the `tnl_...` value sits under the new key and the old key is removed:

```yaml
tunnel:
  id: tnl_...
```

Omitting `tunnel.id` is safe, since a re-run of the setup component reuses the ID already in the `mcp-tunnel` Secret, but moving it explicitly keeps the file accurate. MCP tunnels on Claude Platform are in research preview.